Because Claude Code hooks run in parallel, a plugin cannot count on one of them finishing before another starts. A setup where Hook 1 saves state and Hook 2 reads that state assumes a particular order, and it can fail for that reason. The plugin-dev plugin's hook-development skill lists this mistake among the common pitfalls in `references/advanced.md`, under the name Assuming Hook Order.